A developer has just created an app for Claude account login on a genealogy site, and name and email requests need no extra setup. Next on the list is getting a current identity token later without a browser visit. Is that ready out of the box too?

It isn't. Signing in with Claude (beta; behavior can change) has four scopes, or requestable permissions. An app created for sign-in starts with `openid`, `email`, and `profile` turned on. The fourth, `offline_access`, takes a manual step: open the app's **Permissions** tab and turn on **Offline access** before requesting it.

After that, add it to `scope`, for example `openid email offline_access`. The app then receives a refresh token that represents the other scopes in the request, here `openid` and `email`. A sign-in that omits `offline_access` returns no `refresh_token`.